"Skill bundles" is the Enterprise Admin Console setting that lists skills for the Claude for Microsoft 365 add-in. It accepts up to 200 skills, and the add-in's own limits on skill downloads apply in addition. The console rejects a pre-signed Amazon S3 URL for a skill, because such a URL contains an AWS access key ID. A skill file stored on S3 has to be served through a URL without a key ID, for example an Amazon CloudFront URL.